Once the service that holds a Claude Platform workspace's encryption key becomes unreachable, requests can succeed for up to an hour and then begin to fail. Those failures are retryable on the Messages API, and they are resolved by restoring access to the key management service. You can recognize them by a 503 status with the code `cmek_key_unreachable`. The name refers to CMEK, the customer-managed key that organizations get through Enterprise Data Controls or through Enterprise Frontier Safeguards, which is in beta.